Two developers on a catering team test the same MCP server in different ways. Rosa likes clicking through a visual interface, while Malik lives in his terminal and would rather not open another window.

The MCP Inspector suits both. By default it opens in a web browser, where the Tools tab shows the server's list of tools and the result of each call. Rosa runs `npx @modelcontextprotocol/inspector python path/to/server.py` and works there.

Malik adds `--cli` right after `inspector`. That gives him the same abilities on the command line, one request at a time, and the Inspector prints the tool list and the results:

```bash
npx @modelcontextprotocol/inspector --cli python path/to/server.py \
  --method tools/call --tool-name find_available_rooms \
  --tool-arg day=2027-03-02 --tool-arg hour=10 --tool-arg people=6
```